An IT coordinator keeps losing track of software integration requests because they arrive through tickets, chat messages and spreadsheets at once. Kathie Lui, Product Manager for Central AI at HubSpot, faced that problem as Claude Cowork rolled out across HubSpot, and she called it connector sprawl. She was handling requests to add new tool integrations through ServiceNow requests and Asana tickets, answering questions in Slack, tracking approvals in Google Sheets, and coordinating with HubSpot's security review team. The same kind of work was happening in four different places. According to Lui, Cowork did more than help with one workflow: it was the first tool that could sit on top of all the others, and for someone working across many teams and platforms, she said that continuity is a big shift.